Running `claude -p "/<name> <arguments>"` with nothing piped in is how to recover when a Claude Code skill or command skips a shell command that would read piped text. The arguments go right after the command name, and they should be limited to ones you trust. Use this form when Claude Code says that it `didn't run a shell command that reads piped text`.